`checkJacksonVersionCompatibility` matters only after the Anthropic Java SDK has thrown an exception over its JSON library, Jackson. The SDK throws when it detects an incompatible Jackson version at runtime, for example after a Maven or Gradle config overrode the default version. A developer who is certain that the version is compatible can use this setting on `AnthropicOkHttpClient` or `AnthropicOkHttpClientAsync` to disable the check. With the check disabled, correct behavior of the SDK is not guaranteed.